**I confirm delivery by waiting for each event I send to come back on the Managed Agents stream. It worked until one interrupt never showed up and my client hung. What happened?**

You may have hit one of two exceptions. The Claude Managed Agents stream does echo user-sent events: `user.message`, `user.interrupt`, `user.tool_confirmation`, `user.tool_result`, `user.custom_tool_result` and `user.define_outcome`.

The first exception concerns interrupts. A `user.interrupt` sent while the session is paused at its budget is accepted and ignored, and it never appears on the stream. The second is a `user.tool_confirmation` for a call that closed first, which is not echoed either.

Check whether the session had paused at its budget cap when you interrupted it. For these two event types, avoid blocking indefinitely on an echo.